**`tlsTerminate` as a precondition for srt request rules**

In the Anthropic Sandbox Runtime (srt), `network.tlsTerminate` is the experimental setting that terminates HTTPS CONNECTs in-process so srt can see decrypted requests, and network request rules depend on it. When a rule has to read a host's requests, that host is refused unless `tlsTerminate` was set when the proxy started and `excludeDomains`, the list of hosts not terminated, leaves the host out. A tunnel to the host that hides its requests, such as SSH or SOCKS, is asked about, or refused if a deny rule names the host.